**Which beta flag turns on programmatic tool calling in Go?**

I've been hunting through the `AnthropicBeta` constants in the Anthropic Go SDK for something that enables programmatic tool calling, and another for tool input examples. I assumed both were beta. What am I missing?

**Answer:** You don't need a flag for either. In the Go SDK for the Claude API, both features are ordinary fields on `anthropic.ToolParam`, the regular struct that defines a custom tool. Programmatic tool calling uses `AllowedCallers`, and example inputs go in `InputExamples`. Neither requires the beta namespace (`client.Beta.Messages.New`) or a beta header, so you can stay with the non-beta types and `client.Messages.New`. For programmatic tool calling, also declare `CodeExecutionTool20260120Param` in `Tools` beside the tool that sets `AllowedCallers`.